**Insufficient-scope response and authorization prompts in the MCP Inspector web client**

**Insufficient-scope response** is a per-server setting in the MCP Inspector that can turn step-up authorization off, so a `403` surfaces as an error instead. Step-up means re-authorizing when a request needs scopes the token lacks. While it is on, the web client opens an **Additional permissions required** dialog that lists the scopes, and you confirm with **Authorize**. For re-authorization after an expired or revoked token, the web client shows a **Re-authentication required** banner.